**How script count shapes a Claude Code plugin's scripts directory**

With 5-10 scripts that are all related, a simple Claude Code plugin can leave files like `build.sh` and `test.py` directly in `scripts/`. Once there are 10+ scripts, obvious categories or utilities worth reusing, subfolders by purpose fit better, for instance `build/`, `test/`, `deploy/` and `utils/`. These recommendations come from the plugin-structure skill in the plugin-dev plugin of anthropics/claude-plugins-official, which names the first layout flat scripts and the second categorized scripts.